**Our engineers use Claude for coding help, and our customer-facing app calls Claude too, all from one cloud account. Is it fine to link that one account to Anthropic?**

Separate the two first. Having separate accounts is a prerequisite for linking in Anthropic's Verification Portal when a company has both uses of Claude: internal use belongs in one cloud account and customer use in another.

Internal use means assistants, coding help, or data analysis for you or your team. Customer use means a product or service that people outside your business use, even a free one. For an AWS account or a Google Cloud project, the portal can ask which of the two applies, and changing the answer later requires Anthropic support.